Claude Code is credited, in the description of the Code w/ Claude 2026 session on Base44, with keeping the Base44 team moving through three different bottlenecks. The first was ramping new engineers. The second was compressing the experiment-and-validate cycle. The third was keeping the lights on as the surface area grew. These bottlenecks came as Base44 went from one engineer to hyper-growth.